The frontend of the Simple Chat App, the Claude Agent SDK chat demo in anthropics/claude-agent-sdk-demos, uses Vite + React and runs on http://localhost:5173. That URL is the one to open in a browser to use the app. It becomes available through `npm run dev`, which also starts the Express + WebSocket backend on http://localhost:3001.